A university lab's programmer wrote a handler to file each seminar video once Zoom has finished converting it. The handler never seems to run, although her Windows app records without errors.

One setup step is worth checking. In the Zoom Meeting SDK for Windows, `onRecording2MP4Done()` is the callback that signals completed MP4 conversion and provides the exact path of the local recording. The local-recording guide in the partner-built Zoom plugin, from Anthropic's knowledge-work-plugins repository, lists among its common pitfalls that this callback requires another call first:

```cpp
EnableLocalRecordingConvertProgressBarDialog(false)
```

Both the argument and the timing are part of the requirement. The value is `false`, and the call has to be made before the meeting starts. She should place it in the code that runs ahead of the meeting, not next to `StopRecording()`.